**Q: I assumed `user-removed` in the web Zoom Video SDK hands me a single user object. Is that how the participant events work?**

Not quite. In the Session Join Pattern example from the partner-built Zoom plugin for Claude, both `user-added` and `user-removed` deliver arrays of users. The `user-added` handler is where UI containers for new participants are created. The `user-removed` handler loops over the array and calls `stream.detachVideo(user.userId)` for each departing user, where `stream` is the media stream obtained after joining. A third event, `user-updated`, fires on changes such as a participant's name or mute state, and the example treats it as the place to update UI state.

```javascript
client.on('user-added', (payload) => {
  console.log('User(s) joined:', payload.map(u => u.displayName));
});

client.on('user-removed', (payload) => {
  payload.forEach(user => {
    stream.detachVideo(user.userId);
  });
});
```